Victor's alerting code maps agent errors to on-call messages using a fixed dictionary. One night it crashed on a value he had never seen, `max_output_tokens`.

The `error` field of an `AssistantMessage` in the Python Agent SDK uses the `AssistantMessageError` type, a Literal with six values: `"authentication_failed"`, `"billing_error"`, `"rate_limit"`, `"invalid_request"`, `"server_error"` and `"unknown"`. The underlying CLI process can emit error types outside that list, and the SDK passes them through unmodified. Any unlisted string should be treated like `unknown`:

```python
KNOWN = {"authentication_failed", "billing_error", "rate_limit",
         "invalid_request", "server_error", "unknown"}

if isinstance(message, AssistantMessage) and message.error:
    kind = message.error if message.error in KNOWN else "unknown"
```

With this fallback, Victor's lookup always finds an entry. If he wants dedicated alerts for more cases, the TypeScript `SDKAssistantMessageError` type lists the full set of values the CLI can emit.